**How `allowedAdminConsoleOrgUUIDs` treats unlisted organizations**

`allowedAdminConsoleOrgUUIDs`, a list of organization IDs in a computer's managed settings, also affects organizations that are missing from it. A login or API key of such an organization can bring that organization's server-managed settings to Claude Code. Claude Code 2.1.337 and later limit those server-managed settings when the organization isn't in the list. In versions before 2.1.337, the same settings apply without these limits.